**Is Claude's memory portable? I believe I can import from another AI tool and also get my memory back out later.**

That is right, and it works in both directions. Memory is the Claude app feature, introduced by Anthropic on September 11, 2025, that lets Claude remember your projects and preferences so you don't have to re-explain them. If you have been using a different AI tool, you can bring your memory details from it over to Claude. Going the other way, you can export your memory from Claude, either to keep a backup or to migrate it.